A technology lead at a bond trading desk keeps an inventory of every add-on her traders use with Claude. A trader asked for a U.S. bond data plugin, and she needed the exact name of each tool it brings before she could fill in the entry.

The plugin was ICE Data Services, which analyzes U.S. fixed income trade and reference data. Its page in the Claude marketplace lists six tools:

```
ids_query_trades
ids_get_reference_data
ids_describe_concept
ids_get_schema
ids_classify_trade_size
ids_compute
```

All six names begin with the prefix `ids_`, so she can group them under one heading in her inventory. For the description field, she can record what the plugin does as a whole: it queries bond trades reported to FINRA TRACE and MSRB RTRS, and it looks up bond reference data including coupon details and maturity dates.